# Decision Guide: Reading the Running Context of a Zoom App

A Zoom App can appear in several places within Zoom, and `configResponse.runningContext`, returned by `zoomSdk.config()`, reports which one is current. The zoom-apps-sdk skill in the partner-built Zoom plugin (Anthropic's knowledge-work-plugins repository) lists eight values. Use the questions below to match a value to its surface.

**Is the app beside a live meeting?** The value is `inMeeting`, the meeting sidebar. It is the most common context and has the full meeting APIs.

**Is it beside a webinar?** The value is `inWebinar`, the sidebar for a host or panelist, with meeting and webinar APIs.

**Is it on the Home tab?** The value is `inMainClient`, the main client panel, where meeting context APIs are not available.

**Is it rendering video?** `inImmersive` means full-screen custom rendering with the Layers API, and `inCamera` means a virtual camera overlay in camera mode.

**Is it sharing state?** `inCollaborate` is the shared state context of Collaborate mode.

**Is it in a call or a chat?** `inPhone` is a Zoom Phone call app, and `inChat` is the Team Chat sidebar.

Whatever the surface, the skill's four initialization rules hold. The app calls `config()` ahead of any other SDK method. It can use only the capabilities it listed there. Those capabilities need to agree with the OAuth scopes in Zoom Marketplace. The app also checks `unsupportedApis`, the response's list of APIs the client version does not support, to degrade gracefully.